Anthropic's "Building Effective AI Agents" guide uses a contract review system as an illustrative example of how an architecture can grow. Such a system might start as a single agent using legal skills. As complexity grows, it could evolve into a multi-agent system in which separate agents handle contract analysis, risk assessment and compliance checking, each with its own specialized Skills, meaning domain-specific expertise for that agent.